Two sisters each run a separate tutoring business, and both use the same WhatsApp management service under their own accounts. Before one of them links it to Claude, she asks a simple question: will the assistant show her chats only, or could her sister's students turn up in the results? The service is LetsBot, and its connector listing in the Claude marketplace addresses this directly. According to that listing, everything is scoped to the user's account via OAuth, a standard way of authorizing one service to access an account on another. The listing puts it this way: "you only ever see your own data." By LetsBot's description, then, her connection covers her own contacts, conversations, messages, labels, bot settings and campaigns, and nothing from another account.